**Need an event's id without an `if/else` for every event kind. Java, Claude Managed Agents. Possible?**

Yes, read it from the raw JSON. Session events in the Anthropic Java SDK come in several variants, such as agent messages, tool uses and status changes, and the `id` field that they share is available through `_json()`. Turn that value into a map with `asObject()`, look up `"id"`, and unwrap it as a string:

```java
import com.anthropic.core.JsonValue;
import java.util.Map;
import java.util.Optional;

Optional<Map<String, JsonValue>> obj = event._json().orElseThrow().asObject();
String id = obj.orElseThrow().get("id").asStringOrThrow();
```

The same two lines work on events from the live stream and on past events listed with `client.beta().sessions().events().list(session.id()).autoPager()`, which is what deduplication after a reconnect relies on.